**Anthropic TypeScript SDK upload goes out as `application/octet-stream`**

*I assumed every upload would carry a sensible content type, but my Node stream gets sent as `application/octet-stream`. Bug?*

That is the intended behavior of `@anthropic-ai/sdk`. A stream has no content type, and the SDK labels any untyped upload `application/octet-stream`. When you pass a `File` or a `fetch` `Response` directly, the SDK sends the type that the object already carries.

To pick the type yourself, set `type` in the SDK's `toFile()` helper or in the `File` constructor:

```typescript
import Anthropic from "@anthropic-ai/sdk";

const client = new Anthropic();

await client.files.upload({
  file: new File(["my bytes"], "file.txt", { type: "text/plain" })
});
```

For your stream, wrap it in `toFile()` and supply `type` in the third argument.